# Code review: an MCP host's skill loader

A host application adds support for Agent Skills served over MCP under SEP-2640, the Skills Extension (created 2026-04-23, status Final; the current MCP specification governs later changes). The draft logic, in pseudocode:

```
on resource(uri):
  if uri starts with "skill://":
    resolve first path segment through DNS
    mark resource as a skill

on reading a file inside an approved skill:
  if file name is "SKILL.md":
    apply its frontmatter
```

**The scheme test is not allowed.** A host MUST NOT decide that a resource is a skill because of its URI scheme, and `skill://` gets no exception. There are two valid routes. One is an entry in `skills/list`, the authoritative record of what the server publishes. The other is an explicit reference from the server's `instructions` field, another skill or the user, confirmed with `skills/get`: the server answers for a skill it serves and returns an error otherwise.

**Delete the DNS step.** In `skill://acme/billing/refunds/SKILL.md`, `acme` sits in the RFC 3986 authority position, but it has no special meaning here. Clients MUST NOT attempt DNS or network resolution of it.

**Do not apply frontmatter on read.** A skill directory can contain other skills in descendant directories. To the enclosing skill, those nested files are ordinary supporting files. A nested `SKILL.md` read in that role is plain markdown, and the host MUST NOT act on its frontmatter.

**The approval is being reused.** The second branch lets the enclosing skill's approval cover a nested skill, yet approval is per skill. Loading the nested skill as a skill, or giving effect to its frontmatter, needs fresh, explicit user consent. After activation it follows the rules of any MCP-served skill, including the approval gate on `allowed-tools`.